A consultant who deploys Office add-ins for clients notices that the URL in one organization's install file ends in a long run of settings unique to that organization. He concludes that this install must get its own storage area on each laptop and starts writing that into his handover notes.

The conclusion is wrong for Claude for M365. A third-party manifest is built for one organization and carries that organization's configuration in a query string, so no two are alike. Browser storage, however, is keyed to the address, which consists of scheme, host, and port. A query string is not part of that address.

Every third-party manifest therefore uses the same store on a device as every other Claude for M365 install served from `https://pivot.claude.ai`. The chat history list can still differ from the standard manifest's, because changing connection mode is an identity change.